An engineer at a hotel-reservations company already runs a nightly job that pulls the Activity Feed from Claude Platform's Compliance API. He now wants to add tamper checks on the Access Transparency events in that feed, and he has drafted a ticket requesting a second credential for the new job.

The ticket is unnecessary. The Access Transparency transparency log, a beta feature that records those events in an append-only, signed log, is read through the Compliance API using the very key and scope that the Activity Feed uses. That credential is a Compliance Access Key carrying the `read:compliance_activities` scope. His existing nightly job holds one, so the verification step can reuse it. If the key belongs to a parent organization, it can also read each enrolled child organization's log, provided every request names the child organization.